The Team Chat troubleshooting guide in the Zoom plugin for Claude, a partner-built plugin in Anthropic's knowledge-work-plugins repository, has an entry titled "No Events Arriving" for integrations built on Zoom's Chatbot API. It lists three checks. The first is that the webhook endpoint is publicly reachable over HTTPS. The second is that the correct app or account is installed and subscribed. The third covers the verification settings, meaning the secret token and the validation flow.